**Claude-User**

Claude-User is the Anthropic agent that supports people who use Claude. When an individual asks Claude a question, Claude may access websites through a Claude-User agent. The agent lets site owners control which sites can be accessed through these user-initiated requests. Disabling Claude-User on a site prevents Anthropic's system from retrieving that site's content in response to a user query, which may reduce the site's visibility for user-directed web search.